Reading a workspace's rate limits through the Admin API isn't possible for an organization on AWS, and the same goes for member, invite and API key calls. What remains is workspace management (`/v1/organizations/workspaces`: create, get, list, update, archive), CMEK external keys (`/v1/organizations/external_keys`), telemetry destinations, the Compliance API setting (`/v1/organizations/compliance_settings`: get, update), and two beta endpoints, `/v1/organizations/analytics/usage` and `/v1/organizations/analytics/cost`. CMEK stands for customer-managed encryption keys. These are the only Admin API endpoints available on Claude Platform on AWS.